**Q: User uploads one file, wants the transcript right away. Which Zoom Scribe mode, and what's the flow?**

Fast mode. The `scribe` skill in the partner-built Zoom plugin for Claude recommends it for exactly this case, where a user uploads a single file and expects a transcript immediately. The flow has four steps. The browser uploads the file to your backend. Your backend generates a Build JWT, and then it calls the transcription endpoint:

```
POST /aiservices/scribe/transcribe
```

Finally, the backend returns the transcript JSON to the caller. In this design the browser only hands over the file, and both the Build JWT generation and the call to Zoom Scribe happen on your backend.